**The renderer delegate in Zoom Windows raw video capture**

In the Zoom Windows Meeting SDK, raw video reaches an application through a renderer delegate, a class whose methods the SDK calls back. The raw video capture guide in the Zoom plugin for Claude (a partner-built plugin in the anthropics/knowledge-work-plugins repository) defines one named `ZoomSDKRendererDelegate`, derived from `IZoomSDKRendererDelegate`.

Its header pulls in `<windows.h>` and two Zoom SDK headers, and works inside `ZOOM_SDK_NAMESPACE`:

```cpp
#pragma once
#include <windows.h>
#include <cstdint>
#include <rawdata/rawdata_renderer_interface.h>
#include <zoom_sdk_raw_data_def.h>
#include <fstream>
#include <iostream>

using namespace ZOOM_SDK_NAMESPACE;

class ZoomSDKRendererDelegate : public IZoomSDKRendererDelegate {
public:
    ZoomSDKRendererDelegate();
    ~ZoomSDKRendererDelegate();
    void onRawDataFrameReceived(YUVRawDataI420* data) override;
    void onRawDataStatusChanged(RawDataStatus status) override;
    void onRendererBeDestroyed() override;

private:
    void SaveToRawYUVFile(YUVRawDataI420* data);
    int frameCount;
};
```

Each override answers a different event. `onRawDataFrameReceived` runs when a new video frame arrives, `onRawDataStatusChanged` runs when the raw data status changes, and `onRendererBeDestroyed` runs before the renderer is destroyed.

The frame callback receives a `YUVRawDataI420*`, a picture in YUV420 (I420) format, which stores brightness in a Y plane and color in U and V planes. The object reports its size through `GetStreamWidth()` and `GetStreamHeight()`, and its rotation, which is 0, 90, 180 or 270 degrees, through `GetRotation()`. The three planes come from `GetYBuffer()`, `GetUBuffer()` and `GetVBuffer()`.

The guide's implementation of the frame callback returns at once if the pointer is null. It writes a log line only when `frameCount % 30 == 0`, which works out to roughly one line per second at 30fps. The status callback switches on two `RawDataStatus` values, `RawData_On` and `RawData_Off`, and prints any other status in a default case.